**Where Brex expects the value in spend management to move**

Brex's financial platform brings together corporate cards, spend management, banking and travel, and the company builds its AI features with Claude in Amazon Bedrock. Anthropic's case study of Brex records a belief the company holds about competition in its market: as AI advances, the differentiating value in spend management, meaning what sets one provider apart from another, will move away from software features. Brex expects it to settle on three other things: compliance expertise, partnerships and intelligent automation. The case study names these as areas where Brex excels.

David Horn, Brex's AI lead, gave the reasoning behind this view. "As AI makes software development more accessible, technical features alone won't differentiate solutions," he said. He named Brex's expertise in compliance and its strategic collaborations as what will really matter, and he described them as "things AI can't replicate." Horn said those are exactly the areas where Brex excels and the reason it will continue to lead in spend management. That prediction is his own claim about his company's position.

The belief connects to Brex's working relationships. The case study reports that Brex works closely with both Anthropic and Amazon Web Services (AWS) to extend what Claude does in its spend management product, and it says this collaboration aligns with Brex's view of where differentiating value is heading. The aim of the work, as the case study describes it, is larger than simple automation: Brex wants to create a new paradigm in which finance operations are guided by AI.